`anthropic-beta: ce-claude-code-managed-settings-2026-10-06` is the beta header that must accompany every request to `GET /v1/organizations/claude_code/managed_settings/rbac_group_default`, the Claude API endpoint that returns default Claude Code managed settings for Claude Enterprise organizations. Leaving the header out produces a `404` response. The same `404` comes back when the calling organization is not enabled for this beta.

```bash
-H 'anthropic-beta: ce-claude-code-managed-settings-2026-10-06'
```